**Keeping concurrent predictions in order**

Predictions must line up with their expected labels even when classifier calls run concurrently and are processed as they complete. The Python evaluation code in the Claude Cookbook guide "Classification with Claude" (May 19, 2024) handles this by reserving one slot per ticket in `X` before any call starts, and by remembering the index of every task it submits to a thread pool of `batch_size` workers. A finished call's `future.result()` is placed in the slot its ticket came from. The lookup that makes this possible is `future_to_index`.

```python
import concurrent.futures

results = [None] * len(X)
with concurrent.futures.ThreadPoolExecutor(max_workers=batch_size) as executor:
    future_to_index = {executor.submit(classifier, x): i for i, x in enumerate(X)}
    for future in concurrent.futures.as_completed(future_to_index):
        results[future_to_index[future]] = future.result()
```